A newsroom developer has a lone research agent working correctly, yet editors on deadline want answers that are both quicker and more often right. He assumes that he has to trade one for the other.

His agent follows the Claude Cookbook notebook "Reproduce Claude's agentic search benchmark scores in the Messages API", a single-agent loop in the Python SDK running `claude-sonnet-5-5` with programmatic tool calling, server-side compaction and task budgets. In that design, one agent does all the searching and reading for a question.

The next recipe to try is the Async Multi-Agent Orchestration cookbook, the multi-agent variant. It shows how an N-agent team can exceed the single-agent loop's accuracy at lower latency. This is different from putting the single-agent loop in a thread pool, which runs many questions at once to get through a full benchmark.